`Cross-matter context:` is a flag in the practice-level CLAUDE.md of the commercial-legal plugin (anthropics/claude-for-legal), and its default value is `off`. A matter is one client's or engagement's workspace, stored in its own folder under `matters/`. The matter-workspace skill states that while the flag is `off`, a skill working in matter A is never to read files in `matters/B/` for any other matter B. The skill calls this "the confidentiality guarantee the setting exists to provide."